**Briefing: Zoom RTMS data types and reverse-proxy deployment**

*Subject.* Zoom Realtime Media Streams, abbreviated RTMS, as described by the RTMS quickstart in the Zoom plugin of Anthropic's knowledge-work-plugins repository on GitHub. The plugin is a Claude plugin that helps with planning, building and debugging Zoom integrations.

*What RTMS carries.* According to the quickstart, RTMS has 5 data types: audio, video, transcript, chat and screen share. The quickstart points readers to a companion file, `media-types.md`, for all five.

*When the deployment rules apply.* They concern an RTMS app deployed behind nginx, acting as a reverse proxy, with a path prefix. The quickstart's example prefix is `/my-app/`.

*The rules.* There are three of them:

1. The Socket.IO path must match the nginx config.
2. API calls must use relative paths.
3. Nginx must proxy the WebSocket location.

The first two are shown as JavaScript that reads `window.location.pathname`, and the third is shown as nginx configuration.

*What the WebSocket proxy needs.* Besides its `proxy_pass` line, the quickstart's nginx block contains three directives. One sets the proxied connection to HTTP/1.1, and two pass the upgrade headers:

```nginx
proxy_http_version 1.1;
proxy_set_header Upgrade $http_upgrade;
proxy_set_header Connection "upgrade";
```

The `Upgrade` header takes its value from the nginx variable `$http_upgrade`, while the `Connection` header is given the fixed string `"upgrade"`.